**Claude Code Managed Settings API (beta)**

The Claude Code Managed Settings API, which is in beta, lets a script copy a setting into every group configuration and the catch-all. Group configurations are the per-group server-managed settings available on Enterprise plans, and the catch-all is the configuration for members who match no group configuration. The API requires an Admin API key. Only the organization's Primary Owner can create that key, even though the Owner role can also manage server-managed settings in the claude.ai console.